Grace has just saved a Microsoft Intune app-protection policy for Claude for Intune, the managed version of Claude for iOS on the Enterprise plan, and has an announcement ready for the whole architecture studio. She wants to know whether to send it now.

She should hold it. The policy needs about 30 minutes to reach employees, and anyone who signs in without a policy is signed out right away. After waiting, Grace asks a single employee to sign in to Claude for Intune as a test. She then opens the Microsoft Intune admin center and goes to "Apps," then "Monitor," then "App protection status." Claude for Intune should be listed there for that employee, with her policy shown as applied. With that test done, she can tell the rest of the studio to install the app.